A finance lead is onboarding her entity into Tres Finance and has just kicked off on-chain data collection. She expected Claude to move straight on to checking the balances against an outside reference and asks why it stopped. The `tres-data-collection-commit` skill in the TRES Finance plugin for Claude Code intends that pause. After reporting the result of the commit, which is step 2 of onboarding, Claude suggests validating balances against DeBank as the next step, worded clearly as a suggestion.

The skill tells Claude not to auto-trigger the balance validation skill, `tres-asset-balance-validation`. The user must opt in, because the commit runs asynchronously and the data may not be ready immediately. Once her current balances have been collected, she can say "validate my balances" to run the validation.